**Q: I remember the fake Acme Insurance manual in claude-cookbooks breaking down the paperwork by type of claim. Is that right?**

Yes. Section 2 of `cost_optimization/assets/policy_manual.md`, a made-up manual in the anthropics/claude-cookbooks repository, covers claim intake and lists additional documentation for each claim type. Those types include third-party liability, uninsured/underinsured motorist (UM/UIM), personal injury protection (PIP), rental and glass. A hit-and-run claim under UM/UIM, for example, calls for a police report filed within 24 hours of loss, while a glass claim needs a damage photo, a VIN photo and a vendor invoice showing NAGS part numbers. After the lists come standards for recorded statements (2.7) and for a sworn Proof of Loss (2.8). These requirements are sample data, not real insurance rules.